**Our tagging script can't touch people's private projects, can it?**

*I assumed an API key sees roughly what the person running it would see.*

It can. An Enterprise Admin API key reaches further than a person does: it reads and sets project tags on private claude.ai projects too. Project tags are labels such as `cost_code` set to `CC-4410` that classify Claude Enterprise usage and cost, and the Admin API for them is in beta. The key's scopes decide which requests it can make, with `read:project_tags` for `GET` requests and `write:project_tags` for `POST` requests. Plan your integration knowing that a project's being private doesn't keep the key from reading or changing its tags.